**Why an MDM setting can disappear under a Claude Desktop bootstrap server**

A setting defined in the MDM profile may have no effect once Claude Desktop gets its configuration from a bootstrap server, the self-hosted HTTPS endpoint for per-user settings. There is no fallback to MDM for keys the server is permitted to set. If `inferenceModels` appears in the profile but not in the server's JSON, for example, the app regards it as unset. The fix is to put each desired key into the bootstrap response itself.